**You built a tool with a public URL**

A developer who has built their own tool and made it reachable at a public URL can use it from Claude on the web, on mobile, in Cowork, in Claude Desktop and in Claude Code. The public URL is what places it in the remote category rather than the local one. The step to take is adding it as a remote connector using the custom option.